Four kinds of news come out of a dynamic workflow run in a Claude Managed Agents (beta) session: the run was created, its status changed, something went wrong, or a phase began or finished. An event handler can be organized along the same lines. Creation arrives as `workflow_run.created`. Status changes use `workflow_run.status_running`, `workflow_run.status_idle` and `workflow_run.status_ended`. A run's error or a refused start comes as `workflow_run.error`. Phase progress is `workflow_run.phase_started` and `workflow_run.phase_ended`. Filtering the primary thread's stream on `workflow_run.` selects the whole family.